# Troubleshooting an MCPB Bundle: Questions and Answers

MCPB bundles are `.mcpb` zip archives holding a local MCP (Model Context Protocol) server and its runtime. The answers below draw on the `build-mcpb` skill in the mcp-server-dev plugin, published in the anthropics/claude-plugins-official repository.

**The bundle runs for me but fails for a user. Where do I look first?**
Look for a missing dependency. The skill says "works on my machine" failures in MCPB almost always come down to a dependency that was not actually bundled. It advises testing on a machine without your dev toolchain before you ship.

**How should a Python server carry its dependencies?**
Vendor them into a subdirectory, then pack:

```bash
pip install -t server/vendor -r requirements.txt
npx @anthropic-ai/mcpb pack
```

The entry script also has to prepend that subdirectory to `sys.path`.

**Can I test the server without packaging it?**
Yes. An MCPB server is a standard stdio server, so it can be launched directly under the MCP inspector. For a Node server the command is:

```bash
npx @modelcontextprotocol/inspector node server/index.js
```

**How do I check `manifest.json`?**
Run `npx @anthropic-ai/mcpb validate`, which compares the manifest with the schema, before you pack. If no manifest exists yet, `npx @anthropic-ai/mcpb init` creates one interactively on first use.

**Does packing check the manifest too?**
It does. Besides zipping the server's directory, `npx @anthropic-ai/mcpb pack` validates `manifest.json` against the schema.